Suppose an agent in Claude Managed Agents (beta) is about to be asked to process hundreds of documents, a job it may hand to a dynamic workflow run. A Python client that follows such runs makes two calls in a fixed sequence. It begins by opening the session's events with `client.beta.sessions.events.stream(session.id)`. Only once that stream exists does it submit the request through `client.beta.sessions.events.send`:

```python
task = "Summarize each of these documents."
with client.beta.sessions.events.stream(session.id) as stream:
    client.beta.sessions.events.send(session.id, events=[
        {"type": "user.message", "content": [{"type": "text", "text": task}]},
    ])
```

The SDK adds the `managed-agents-2026-04-01` beta header to both calls automatically.